**Q: "Evals for AI Agents" webinar from Anthropic: whose practices does it show, and doing what?**

It shows the practices of teams that Anthropic's Applied AI team works with. According to Anthropic's description of the on-demand session, whose full title is "Evals for AI Agents: How Product Builders Get the Most Out of Every New Model", you see three things those teams do. They evaluate agents end to end. They decide quickly whether a new model is worth switching to. They also stay confident that their product performs at the level customers expect. The real examples in the session come from startups building on Claude.